`$batch->id` is the handle for a message batch in the Claude PHP SDK. It comes from the batch object that `$client->messages->batches->create(requests: [...])` returns, and the two later calls both take it as their argument: `retrieve()`, used to poll the batch's `processingStatus`, and `resultsStream()`, used to read the results. It identifies the whole batch, whereas `customID` labels a single request inside it.

```php
$batch = $client->messages->batches->create(requests: $requests);

$client->messages->batches->retrieve($batch->id);
// Once processingStatus === 'ended':
$client->messages->batches->resultsStream($batch->id);
```